**Handling empty and unticked fields in MCP forms shown by Claude**

A boolean that arrives as `false` means no, and so does a boolean that doesn't arrive at all. Listing a boolean field in `required` is best avoided, since Claude's handling of it varies from place to place. Text needs similar care in a Claude chat conversation: clearing a default can produce an empty string, while leaving an optional field empty can drop it from the answer. A remote Model Context Protocol (MCP) server on specification version 2026-07-28 meets these cases when reading `content` in the answer to a form elicitation, its schema-based request for the person's input.